The Agility CMS MCP server, which connects AI assistants to the Agility CMS headless content management system, is not limited to one instance. Its Claude marketplace listing says it works across multiple Agility instances under one account. The listing names agencies and enterprises with several brands as the users this helps, because they can switch contexts in a single conversation.